**Q: For a log line, I just want "N requests worked" from my Claude batch. Must I stream every result in Java and tally them myself?**

No tallying is needed. The `MessageBatch` object in the Java SDK carries the number already, and `batch.requestCounts().succeeded()` reads how many requests in the Message Batches API batch succeeded:

```java
batch = client.messages().batches().retrieve(batch.id());
System.out.println("Succeeded: " + batch.requestCounts().succeeded());
```

For the final figure, read it from a batch object retrieved after `processingStatus()` equals `MessageBatch.ProcessingStatus.ENDED`. The count doesn't identify which requests worked; for that, go through `resultsStreaming(batch.id())` and check each response by its `customId()`.